An unknown contributor has opened a large pull request against Tomás's open-source charting library on `github.com`. He wants it examined closely, but he is reluctant to check out a stranger's branch on his machine and run tools inside it.

Ultrareview, a research preview feature of Claude Code, can review the pull request without that checkout. It is a deep review by a fleet of agents in a cloud sandbox, and the pull request is cloned in the cloud, so its branch isn't needed locally. Tomás stays on a branch he trusts and passes the PR number:

```bash
claude ultrareview 1234 --trust-workspace
```

The branch matters because `--trust-workspace` trusts his current folder for that run, and git and Claude Code can then run programs named in its git configuration and project settings. The flag requires Claude Code v2.1.309 or later.